**Q: I'm new to evals. What problem is the eval-audit-and-sweep skill from Anthropic's cwc-workshops repository meant to solve?**

It serves two kinds of users, and both already have an LLM evaluation suite (an eval). The first kind wants to audit the quality and reliability of that suite. The second wants to learn which Claude model and which inference parameters give the best quality-per-dollar and quality-per-second for their specific task. The eval-audit-and-sweep skill answers the second question with a parameter sweep, which runs the existing eval across different models and settings so the results can be compared. The skill is an example exercise from the "Picking the Right Model" workshop at Code with Claude.